A theater's box office asks Claude about seat availability through one server, and the developer has an empty second machine ready. She needs to know what to create on it before copying anything across.

For an added Docker Compose host on a Claude Enterprise MCP tunnel, she prepares a deployment directory with a `.env` file whose values come from the first host's file, the first host being the one set up first:

```bash
mkdir -p mcp-tunnel/config && cd mcp-tunnel
cat > .env <<'EOF'
TUNNEL_ID=tnl_01...
TUNNEL_DOMAIN=abc123.tunnel.anthropic.com
PROXY_IMAGE=us-docker.pkg.dev/anthropic-public-registry/images/tunnel-gateway@<gateway-digest>
TUNNEL_CLIENT_IMAGE=us-docker.pkg.dev/anthropic-public-registry/images/tunnel-client@<client-digest>
EOF
sudo install -d -m 0700 -o 65532 -g 65532 data
```

She swaps in the theater's tunnel ID, tunnel domain and image digests. The last line creates `data` with mode `0700`, owned by user and group `65532`. If the machine already runs a tunnel stack from a directory named `mcp-tunnel`, she needs another install name, because reusing it replaces that stack's containers and can overwrite its files.